**Any organization whose people take Claude Academy courses can list enrollments over the API, right?**

*I assumed that taking courses is the only prerequisite.*

No, two conditions apply to the organization itself. The Admin API endpoint that lists Claude Academy enrollments (each one a member's record in one course) is available only to Claude Enterprise organizations. Among those, it isn't available to any organization that has HIPAA readiness enabled.

So confirm both points before you design an integration: your organization is a Claude Enterprise organization, and HIPAA readiness is not enabled for it. After that, you need an Enterprise Admin API key with the `read:academy` scope to make the request.